**Q: What scope does a Zoom chatbot need, and how does it get onto my app?**

The typical one is `imchat:bot`. According to the team-chat skill in the partner-built Zoom plugin (in Anthropic's knowledge-work-plugins repository), it is added by enabling the Chatbot feature on the Zoom app. The skill writes the word "scope" in quotation marks for this entry. `imchat:bot` belongs to the bot-level Chatbot API, which authenticates with client credentials and typically sends bot messages through `POST /v2/im/chat/messages`. It is separate from the typical scopes of the user-level Team Chat API, which are `chat_message:write` and `chat_channel:read`. If your app needs `imchat:bot`, the step to take is turning on the Chatbot feature.